**Hotfix went wrong at 2 a.m. What do I put in the request body to get last week's plugin version back?** *We publish with the Claude Enterprise Plugins API.*

Put last week's version ID in `served_version_id` and send it to the plugin itself with `POST /v1/organizations/plugins/{plugin_id}`. The served version is the one that members receive, and version IDs start with `pluginver_`.

```json
{"served_version_id": "<the earlier version's ID>"}
```

When the fixed build is ready, promote it with the identical request and `{"served_version_id": "<the new version's ID>"}`. Only the ID differs between moving forward and moving back. The call needs an Enterprise Admin API key with `write:plugins`. Setting the served version also pins the plugin, and a plugin cannot be unpinned, so every later build that you want served must be promoted.